**`CleanSDK()` cleanup pattern**

`CleanSDK()` is the example shutdown function in the Zoom plugin's Linux reference for the Zoom Meeting SDK. It begins by calling `unSubscribe()` on the video and audio helpers. It then destroys the auth, setting and meeting services, acting only on those that exist and setting each pointer to NULL. `CleanUPSDK()` is the final call.

```cpp
void CleanSDK() {
    if (videoHelper) videoHelper->unSubscribe();
    if (audioHelper) audioHelper->unSubscribe();
    
    if (m_pAuthService) {
        DestroyAuthService(m_pAuthService);
        m_pAuthService = NULL;
    }
    if (m_pSettingService) {
        DestroySettingService(m_pSettingService);
        m_pSettingService = NULL;
    }
    if (m_pMeetingService) {
        DestroyMeetingService(m_pMeetingService);
        m_pMeetingService = NULL;
    }
    
    CleanUPSDK();
}
```